**An empty slot in the on-call rotation**

A freelance marketplace is preparing a Claude-powered proposal writer whose encrypted records go to the company's own bucket. The launch runbook assigns owners for outages and billing alerts. Next to "flagged activity," the developer wrote "Anthropic handles it."

That line is wrong under Enterprise Frontier Safeguards (EFS), the beta Zero Data Retention offering for eligible organizations using Claude's most capable models, such as Claude Fable 5.2. Anthropic runs automated safety monitoring and sends the flagged cases it finds, called Safety Cases, to the organization. Anthropic Human Review is always off with EFS, so no reviewer at Anthropic examines them.

The marketplace's own people receive each Safety Case, investigate it, and respond to it, so the runbook needs a named owner for that work. On Claude Platform, EFS applies to every request to every model in the workspace once it takes effect.